# Questions and answers: streamed replies and client-side fallback

These answers concern client-side fallback, the beta Claude SDK middleware that resends a refused Messages API request to the next model in a list you configure. The code is for the Python SDK.

**Do I have to open a second stream when the first model refuses?**
No. The middleware appends the fallback model's events to the stream that is already open, so the reading loop doesn't change.

```python
from anthropic import Anthropic, BetaFallbackState, BetaRefusalFallbackMiddleware

client = Anthropic(
    middleware=[BetaRefusalFallbackMiddleware([{"model": "claude-opus-4-8"}])],
)
state = BetaFallbackState()

with (
    state,
    client.beta.messages.stream(
        model="claude-opus-5-5",
        max_tokens=1024,
        messages=[{"role": "user", "content": "What makes a password hash slow to crack?"}],
    ) as stream,
):
    for text in stream.text_stream:
        print(text, end="", flush=True)
    response = stream.get_final_message()
print("\nServed by", response.model)
```

**Where do I learn which model produced the text?**
Read `model` on the message that `stream.get_final_message()` returns.

**Why is `state` in the `with` statement?**
`BetaFallbackState` remembers the model that took over. Make one for each conversation and include it on every request, and subsequent turns will bypass the model that declined.

**How far does the middleware go down the list?**
It keeps forwarding the original request until some model answers or the list is used up.

**Can a refusal still reach my code?**
Yes, in two ways. Certain refusals aren't retried during a stream. Also, when all the models decline, the result is the final refusal and no error is raised. Check the stop reason on the final message before you treat the reply as an answer.